**Q: We don't use CloudFormation or Terraform. Can we still keep Claude's safety data in our own S3 bucket, or is a template mandatory?**

You can do it with your own tooling. Customer-owned storage, part of Enterprise Frontier Safeguards (EFS, in beta), keeps a workspace's Sealed Safety Data in a bucket in your own cloud account. On Amazon S3 it needs three things in your AWS account: the bucket, a KMS key, and IAM roles that give Anthropic access.

The difference between the routes is the amount of work. With CloudFormation or Terraform, a single setup file from the Claude Console creates the bucket, the key, and the roles together. With your own tooling, you create each of the three yourself, and they need to match what the file defines.